**Copies of the lead follow the session's replacement servers**

Picture a lead agent in Claude Managed Agents (beta) that delegates to copies of itself and to a separately saved reviewer. A session starts with a replacement set of MCP servers for the lead. The lead uses the new set, and so do its copies, listed through the entry `{"type": "self"}`. The reviewer, referenced by ID, carries on with the servers in its own definition. The mechanism that makes the replacement is the set of agent configuration overrides passed at session creation.